Before every large agent refactor, Oluwaseun copies his whole project folder by hand so that he can bail out if things break halfway. He only ever needs the latest good copy.

File checkpointing in the Claude Agent SDK has a pattern for this need, called "checkpoint before risky operations". A checkpoint is a prompt that starts a turn, identified by its user message's UUID. The pattern holds a single variable with the most recent checkpoint UUID and overwrites it at each such prompt. If something goes wrong during processing, the code calls `rewind_files()` (Python) or `rewindFiles()` (TypeScript) with that UUID right away and breaks out of the loop. No session ID is needed, because the rewind happens during the stream.

Coverage is narrower than a folder copy: checkpointing tracks changes from the Write, Edit and NotebookEdit tools, and subagent edits aren't tracked.